Revoking a person's Google Cloud access does not halt the recurring agent runs that person set up. This holds for scheduled deployments (Claude Managed Agents, beta) on Claude Models on Google Cloud (Anthropic managed), where the cron schedule goes on starting sessions without its creator. An administrator who wants those runs to end has two tools. Pausing suppresses future scheduled triggers and can be reversed, while archiving ends the schedule permanently. In the Python SDK they are `client.beta.deployments.pause(deployment.id)` and `client.beta.deployments.archive(deployment.id)`.